**Loading Agent Skills with no extra infrastructure**

An agent whose model can already read files needs nothing new to load Agent Skills. The skill catalog shown to the model lists the path of each `SKILL.md`, the file containing a skill's instructions. To use a skill, the model calls the ordinary file-read tool on that path and gets the file content as the tool result. This simplest option, which depends on the model having file access, is known as file-read activation.